An online shop asks Claude to write product blurbs and gets back several paragraphs with an introduction and alternatives, when the page has room for two sentences. The extra text is billed as output on the Claude API.

Long visible responses have three controls, each with its own role. The main one is the prompt: specify the output shape and include an example, such as a finished two-sentence blurb. Next, `max_tokens` acts as a backstop behind that instruction. Last, a stop-sequence sentinel handles early exits: the prompt tells Claude to emit an agreed marker when it should finish early, say for a listing with nothing to describe, and the marker is set as a stop sequence.

Output-token hygiene of this kind counts as a free win, lowering spend without lowering quality.